Splitting Claude's reply on line breaks was a quick fix in a toy store's Python support script. The developer wants something tied to the response's structure, because the summary is shown to agents and the label chooses the team.

When a ticket classification prompt asks Claude for `<summary>` and `<intent>` tags, each part of the response sits in its own XML tags, and regular expressions can extract them separately:

```python
import re

summary_match = re.search(r"<summary>(.*?)</summary>", summary_and_intent, re.DOTALL)
summary = summary_match.group(1).strip() if summary_match else ""

intent_match = re.search(r"<intent>(.*?)</intent>", summary_and_intent, re.DOTALL)
intent = intent_match.group(1).strip() if intent_match else ""
```

Here `summary_and_intent` is the text of the Claude API response. The script can now act on each part alone, for instance using only `intent` to decide who gets the ticket.